A continuous-improvement engineer has an hour to get Claude for Manufacturing running. She cannot say whether breaks count toward planned production time, she doesn't know the shift pattern at the company's second site, and she has no event recorded in two systems to test the clocks against. She wonders whether to postpone setup until she has answers.

She can go ahead. The plugin's `onboarding` skill has a rule that setup never blocks, and it treats all three of her gaps as deferrable: an untested offset, a missing planned-production-time definition, and a second site's shift pattern. Each goes on the gaps list, the list of anything still missing that onboarding hands back, with the affected skills named. Planned production time, for example, is the denominator of OEE availability, which `daily-production-report` computes. The untested offset is recorded as declared but unverified.